A gateway cannot learn from a Claude Tag identity token which person made the request, and it finds no `groups`, `roles` or `scope` claims to authorize on; the token identifies the organization and the agent. Code that reads claims should expect a missing one to be omitted, because an absent claim is never delivered empty. Three names are set aside but present in no token, so no rule should be built on them: `platform_user_id`, `actor_sub` and `account_id`.